Picture a design in which overnight summarization jobs go through the Batch API and daytime traffic relies on a Priority Tier commitment, and someone proposes speeding up token output for both. Neither path can take the faster inference configuration. Batch API requests can't use it, and a Priority Tier commitment can't be paired with it. The feature ruled out in both cases is Claude fast mode, requested with `speed: "fast"`.